# Retrying after "bound to a different conversation" does not help

The Claude API's 400 error "The block is bound to a different conversation" cannot be cleared with a retry. It means a thinking block failed the prefix check of preserved thinking (on models such as `claude-opus-5-6`), which fails when content before the block has changed. An identical request carries the same history, and that history still contains whatever your code altered. The message's suggestion "Remove the block" is also incomplete: deleting just the one thinking block it names isn't enough.